**Replacing a sticky-note list of shutdown rumors**

A property-management app uses several Claude models: Claude Fable 5 drafts lease summaries, and others triage maintenance tickets. Its developer tracks which ones might be switched off through a list of dates picked up from colleagues, and no longer trusts it.

One Claude Platform page covers every Claude model. "Model deprecations", at https://platform.claude.com/docs/en/about-claude/model-deprecations, gives each model's lifecycle status and its retirement commitment. The developer can look up every model the app calls and replace the hearsay with those entries.

For Claude Fable 5, released June 9, 2026, the status is Active (legacy), and retirement will come not sooner than June 9, 2027. That date is the earliest possible retirement, not a scheduled shutdown day. The model is still available, though the developer should consider migrating the lease summaries to Claude Fable 5.2, the current Fable model.